**Four needs of a contextual ingestion job and the class that covers them**

An ingestion job that has Claude write context for many document chunks benefits from working on several chunks at once, reusing each document through prompt caching, reporting how much the cache saved, and keeping its results. In the Claude Cookbook contextual retrieval guide dated September 13, 2024, concurrency comes from Python's `ThreadPoolExecutor`, caching is automatic, token counts are tracked to measure cache performance and savings, and the embeddings are written to disk along with the contextualized metadata. One class, `ContextualVectorDB`, provides all four.